One edit to an earlier turn invalidates every `thinking` block after it on a preserved-thinking model such as Claude Fable 5.2, and the stale block fails again on each later Claude API request, so counting requests overstates the damage. A log of what was dropped and the reason, kept per turn and per conversation, comes from replaying a capture with the controls enabled. `drop_block_probe.py` performs that replay; it is dependency-free Python 3, uses credentials only in live modes, and does not print them.